**A when-to-search rule that left tool calls unchanged**

Adding a rule that tells a Claude-powered app to search more often predicts a rise in the tool-calls column of an eval hill-climb. If the new round shows the same figure as before, the claude-api skill's `/claude-api hillclimb` loop treats the eval runner as buggy. Such mismatches are caught before the report is shared, by confirming that all metric and perf columns exist, look believable and fit the round's change. This per-round spot-check applies to the status table, plus the Summary tab under the full viewer.